When a checker complains, the first move is to fix the code or its types, because a suppression is usually a sign that the code is doing something wrong. Any suppression left in place must name the rule it silences and have an obvious reason. Bypassing the type system is treated with similar caution, as something occasionally needed that more often points to code in need of restructuring. "Type safety comes first" is how `CLAUDE.md` in the anthropic-sdk-typescript repository puts it.